The deployment's client is the Keycloak client added for a self-hosted Claude Managed Agents deployment whose workload authorization grants the realm accepts. Its client ID must not be the deployment's issuer URL. **Client authentication** is on, **JWT Authorization Grant** is its only flow, and the identity provider added for the deployment is allowed. On the **Credentials** tab the administrator selects **Signed JWT**, and on the **Keys** tab imports the deployment's key set as a **JSON Web Key Set**.